# Review levels in Claude Code Review

Code Review is the feature that has Claude review GitHub pull requests for a Claude organization. Its review level determines how thorough each review is, and cost rises with thoroughness. An Owner or Claude Ship admin manages the level in **Organization settings > Claude Ship** on claude.ai, where one default covers the organization and individual repositories can override it.

## The three levels

**Quick** is a lighter pass. It finishes fastest and has the lowest cost. **Standard** balances depth, speed and cost, and it is the default level. **Deep** is the most thorough pass, so it takes the longest and costs the most.

## The organization default

To change the default, select a level under **Review level** and confirm the choice with **Change level**. Every repository uses that level unless it has been given one of its own.

## Overriding one repository

Click **Edit** on the repository's row and select a **Review level** there. This control has no confirmation step, because the level saves as soon as it is selected. The first option in the list, **Default**, makes the repository follow the organization's level, so selecting it is also how an override is undone.

The two controls therefore differ in how they save. The organization default needs **Change level**, while a repository's level takes hold on selection.

## When a change takes effect

A new level applies to reviews that start after the change. That holds for both the organization default and a single repository's level. If an admin moves a repository from Standard to Deep, the next review to start there is the first one that runs at Deep.